Preparing for a company's earnings ahead of their release can start with a request to Claude like "Prep me for Salesforce's Q3 earnings". The response is described as a research report, sourced from S&P Capital IQ, on consensus estimates, key themes to watch, recent performance and the competitor landscape. This example appears in the Claude Marketplace listing for the S&P Global plugin.